Which transactions deserve to be hand-picked for a SOX 404 control test? Candidates include those above a defined dollar threshold, unusual or non-standard ones, and those at period end, where cut-off risk arises. Related-party transactions, manual or override transactions, and transactions with new vendors or customers also qualify. Every item chosen this way needs its rationale documented. This is the method for targeted (judgmental) selection described by the `audit-support` skill in Anthropic's finance plugin.